**What to put in `egress.fqdnGke.hosts`**

`egress.fqdnGke.hosts` lists the hosts that a sandbox may reach on port 443 when the `cma-sandboxes` Helm chart has `egress.mode` set to `fqdnGke`. The chart runs Claude Managed Agents (beta) sandboxes on Kubernetes, and this mode applies to Google Kubernetes Engine (GKE) with Dataplane V2. The entry `api.anthropic.com` should stay in the list, with one exception: sandboxes that call the Claude API through a proxy. Beyond that entry, add each host that your agents' commands depend on.